**After every push** is the starting **Review runs** value for a repository added to Claude Code Review through the **Add a repository** dialog. **Review runs** is the setting for when pull requests get reviewed. One exception applies: if the repository's GitHub organization is covered as a whole, meaning **Review runs** is set on the organization's row in the **Repositories** table, the new repository takes that row's setting instead.